To revoke a connect token or a certificate authority (CA) on a Claude Enterprise MCP tunnel, open the three-dot menu for that specific credential on the tunnel's page and choose **Revoke**. This is done by someone with the Owner or Primary Owner role, who reaches the page in claude.ai through **Organization settings > Tunnels** (https://claude.ai/admin-settings/tunnels).